Duplicate agents or duplicate scheduled deployments appearing after consecutive `ant apply` CI runs can mean that the earlier run's state was lost. The same loss can show up another way: if that earlier run updated a resource as well as creating new ones, the later run refuses to apply rather than duplicating anything. Either symptom follows when the earlier job's lockfile, `claude-lock.json`, did not land on the default branch.